A one-line prompt tweak asked a Claude-powered chess commentator to bold the names of openings. The eval score, assigned by another model rating each commentary, leapt from 62 to 88.

A grader of that kind is called model-as-judge, and eval hill-climbing (improving a Claude app round by round against a fixed eval) treats such a leap as suspicious before treating it as good news. A change can happen to introduce a surface pattern the judge rewards, and a gamed judge looks exactly like a breakthrough until someone checks.

The warning sign is a jump larger than the change could plausibly explain, and bolding a few words hardly accounts for 26 points. The check is manual: read a handful of the new commentaries by hand, show them to the app's owner, and confirm that the judge is not simply rewarding the bold text.